**Four checks before a client's conversation ID reaches a session**

A conversation ID from the browser must pass four tests in the Chat SDK × Claude Managed Agents quickstart: it has to have the shape of an ID, resolve to a session, belong to this quickstart's agent, and point to a session that is not archived. A failing ID gets a 404 from `/api/history`, and `runTurn` will not run the turn. Every route that touches a Managed Agents session applies these tests, and forks of the anthropics/claude-quickstarts code are told to keep them wherever a client supplies a conversation ID. The function responsible is `ownedSession()` in `src/managed-agents.ts`.